**Q: Our MCP Working Group has an idea aimed at the release after this one. Do we have to stop working during the freeze, or can we land the spec text early?**

Keep working, but don't land it yet. SEP-3398, the Model Context Protocol (MCP) release cycle proposal accepted on 2026-10-14, has Working Groups continue drafting, prototyping, gathering community feedback and running internal reviews through the whole release cycle, freezes included.

The limit is on where the change lives. Specification changes meant for a later release stay in proposal branches or pull requests until the current release is published. If a March release is stabilizing and your change targets September, it waits in its branch or PR until the March specification is out.